# Annotated layout: ordering a prompt for a Claude API repair-manual agent

An agent helps technicians using a long repair manual that is read again on every Claude API call. The outline below is a layout sketch, not request syntax.

```text
1. Instructions              (static)
2. Repair manual             (static)
--- cache breakpoint ---
3. Today's date, ticket ID   (dynamic)
4. Device record             (prefetched, dynamic)
5. Technician's question     (dynamic)
```

**Lines 1 and 2.** With prompt caching, static content goes first. The breakpoint marks where the cached part ends, and anything dynamic placed above it reads cold. The date and ticket ID therefore sit on line 3.

**The size of line 2.** For a long prompt read again on every call, caching is the first lever. Trimming or deferring input tokens the task doesn't use is the second, for example chapters on devices this ticket never touches. Had the prompt been short, the gain in seconds could be too small to see even with a large cost saving, because the two savings are separate things.

**Line 4.** The application already knows the device, so it prefetches the record and saves the agent a model call to ask for it. The caveat is that a prefetch can delay the first visible output.

**Outside the layout.** Prefetching is one of four levers for a loop slowed by many model calls. The others are programmatic tool calling, moving steps to code, and returning more per call. The last of these has its own cost, since bigger pages add input tokens.